**The `anthropics/claude-plugins-official` repository**

`anthropics/claude-plugins-official` is a GitHub repository whose `plugins` directory holds Anthropic's own plugins. These are complete worked examples of the Claude Code plugin layout, in which a plugin root contains a `.claude-plugin/plugin.json` manifest alongside component directories such as `skills/`. Examples there include `feature-dev` and `code-review`. The directory is at https://github.com/anthropics/claude-plugins-official/tree/main/plugins.